**`media_rejected_error` (Claude Managed Agents, beta)**

`media_rejected_error` is an error type carried by a `session.error` event in the Claude API's Managed Agents beta. It means the agent went on without an image or document because a model request was rejected for a cause that has no error type of its own. The image or document itself may be fine. The error object has these fields: `type`, `event_id` (string or `null`), `content_index` (number or `null`), `message`, and `retry_status`.